Replacing the packaged `apply-seccomp` binary in Anthropic Sandbox Runtime (srt) works in two ways on Linux. In the plain case, a substitute path is given, and srt keeps to its packaged copy if that path holds nothing. In the multicall case, the binary picks its behaviour from the `ARGV0` environment variable, and the path is taken exactly as written, is never checked for existence, and has to resolve within the bubblewrap namespace. The path goes in `applyPath` and the multicall case is selected by `argv0`, both under the Linux-only `seccomp` option.